Amara is sketching a follow-up assistant for a veterinary clinic, where staff would type things like "remind me about the vaccine booster in ninety days." She plans to use Claude on Vertex AI and wonders how to break the work into pieces.

The reminder project in the Claude Academy course "Claude with Google Cloud's Vertex AI" offers a ready breakdown. It uses three custom tools (abilities that the developer builds and Claude calls) that work together:

- **Get the current date time** tells Claude when "now" is, including the exact time.
- **Add duration to date time** does the math of adding a time period to a date.
- **Set a reminder** creates the future notification.

Each tool covers one limitation that Claude has on its own. The course implements them one at a time, beginning with the date and time tool, and Amara can build hers in the same order.